**Who issues and who accepts an ID-JAG**

A single product can both issue an Identity Assertion JWT Authorization Grant (ID-JAG) and accept it, although these are two distinct roles. Issuing belongs to the enterprise identity provider. Accepting the grant and answering with an access token belongs to the authorization server of the MCP (Model Context Protocol) server. Together with the MCP client, which carries the ID-JAG from one to the other, they take part in the Enterprise-Managed Authorization flow.